Vambe's team tested multiple AI models while developing its conversational sales platform. The Claude Platform case study on the Chilean startup says Claude consistently outperformed on the capabilities that mattered most for commercial automation: checking inventory databases, calculating pricing, booking appointments, updating CRMs and processing payments. The case study does not tie this comparison to one Claude version, though it names Sonnet 3.5 as the release with which Vambe's function calls became reliable.